A property management group gives each letting office a panel showing who got in, who left, and whose attempt failed. Its developer planned to forward these events from headquarters by hand.

Forwarding is unnecessary, because the Activity Feed of Claude's Compliance API already copies them from the parent organization to linked organizations. Four types go to the organizations the member belongs to: `sso_login_succeeded`, `magic_link_login_succeeded`, `social_login_succeeded` and `user_logged_out`. Two failure types, `sso_login_failed` and `magic_link_login_failed`, go to the organizations of whichever member has the email address that was used. These six are the only sign-in and sign-out types that get copied. Each office's panel reads them with a key restricted to that office's organization, since a parent key never returns copies. Activities from before December 2026 have no copies.